**What does the payload of an encryption key webhook look like, and which field holds the workspace?**

There's no workspace field, because several workspaces can share one customer-managed encryption key. Claude API organization webhooks (beta) identify the key itself, in `data.id`, which starts with `ekey_`:

```json
{
  "type": "event",
  "id": "whe_8c1d5e2a9f4b7036d1e8a5c2f9b40d73",
  "created_at": "2026-11-20T09:14:07.482913Z",
  "data": {
    "type": "external_key.failed",
    "id": "ekey_011CZkZFr7KpXc4nMgSvQh3w",
    "organization_id": "org_011CZkZBj9RsYd3wNcHvKq6t"
  }
}
```

The top-level `type` is `event`, so read `data.type` to tell `external_key.failed` from `external_key.recovered`. The top-level `id` belongs to the event and isn't the key's ID. To map the key to workspaces, list them with `include_default=true` and match `external_key_id`.